**Guarding against Terraform runs with another organization's credentials**

Someone who works in two Claude organizations may start Terraform with the wrong one's credential loaded. The Anthropic Terraform provider catches this at the outset, before planning as well as before applying, by confirming which organization owns the credential. On a mismatch it reports both organization IDs and declines to continue. The run can proceed once you supply credentials for the pinned organization or edit the pin to match. On the Claude API, the pin that drives this check is the provider block's `organization_id` argument.